**`needs_review` in the Claude Cookbook content policy enforcement pipeline**

`needs_review` is a verdict in the Claude Cookbook content policy enforcement pipeline, in which Claude extracts typed fields and a deterministic rule engine decides the outcome. In production, content with this verdict should be routed to human reviewers, and the rate of such verdicts should be monitored over time. Rising nulls on a particular extracted field usually mean that the field's description in the extraction schema needs work.